To make a fitness-coaching bot's replies uniform, its Go developer uses two tricks. She writes the first words of the bot's answer herself ("Today's workout:") and puts them last in the conversation, and she fixes typos in old user messages before resending the history.

Each trick can earn a 400 error from Claude Sonnet 5.6, which has two rules for the Messages API's `messages` array (`Messages` in Go and C#).

First, the array must not end with a prefilled assistant turn, meaning a partly written reply for the model to continue. The "Today's workout:" opener has to come off the end.

Second, when a request sends thinking blocks back, everything before them must be unchanged. Thinking blocks are the `thinking` content blocks that Claude Sonnet 5.6 returns in its responses. Correcting a typo in a message that precedes one is a change, so those messages need to be resent exactly as they were.